**What a Windows video application can do with Zoom's SDK**

A Windows developer may want to read or inject raw YUV I420 video frames and PCM audio, share a screen or custom content, record to Zoom cloud, or stream to an RTMP endpoint. The same application might exchange chat messages, send custom messages over a command channel, show real-time speech-to-text, manage session joins and leaves, or be written in C# with full .NET Framework integration. The Zoom plugin's video-sdk/windows skill lists each of these capabilities as a key feature of the Zoom Video SDK for Windows.